**Q: I'm writing my first tool-calling loop against the Claude API. After each response, how does my code know whether to go around again or quit?**

Check the response's `stop_reason` and branch on it. There are three cases:

- `tool_use`: Claude wants one or more of your tools. Run the requested tools, send back the results and loop again.
- `end_turn`: Claude is done. Print the final text and end the loop.
- Anything else, such as `max_tokens` or `refusal`: end the loop as well.

Only `tool_use` continues the loop. In the Python SDK, you read the value as `response.stop_reason`. For the third case, print that value before you break so you can see why the run stopped early.